Endpoint and network prerequisites deserve a check before an enterprise deploys Claude Cowork, because endpoint and network issues are the most common cause of deployment problems. Admins should verify that the fleet and network can support it by ensuring three things: required domains are allowlisted, minimum OS versions are met, and any proxy or firewall rules permit Claude Cowork traffic.